**Which numbers to watch while scaling Claude at a nonprofit**

What share of users is active each week? What share has 10+ chats? How widely have projects been adopted, as a percentage? An admin scaling Claude across a nonprofit keeps an eye on these three figures, and organizations on Team and Enterprise plans can view usage analytics. The Claude for nonprofits admin guide calls the figures leading indicators and assigns them to Phase 3, Acceleration, which covers scaling and integration.